The `tool_actions` breakdown in the Claude Code Analytics API covers four Claude Code tools: Edit under `edit_tool`, MultiEdit under `multi_edit_tool`, Write under `write_tool` and NotebookEdit under `notebook_edit_tool`. Every tool entry has two counts, `accepted` and `rejected`, giving the number of that tool's proposals the user took and the number the user declined. Two of the four entries from a sample record:

```json
"multi_edit_tool": {
  "accepted": 12,
  "rejected": 2
},
"notebook_edit_tool": {
  "accepted": 3,
  "rejected": 0
}
```